Priya runs the operations group at a logistics firm. Her director has asked her to bring a desktop AI agent to the whole department, and she has three questions written on a sticky note: which work to begin with, how to run a trial, and how to spread it once something works.

Anthropic's guide "Deploying Claude across your organization" is built around those three questions. It walks through how to deploy Claude Cowork across a business function, covering where to start, how to structure a pilot, and best practices for scaling what works. Claude Cowork is the Anthropic product that connects to a user's desktop and files for end-to-end task completion. Because the guide takes a business function as its unit, Priya can read it with her own department in mind and match each of her questions to one of its three topics.